# Decision guide: which attribute answers an approval question

The Claude for M365 add-in (Excel, PowerPoint, Word, Outlook) records tool calls as `agent.tool_execution` spans when it reports to a custom OpenTelemetry collector. Claude Enterprise organizations and direct-provider deployments (Amazon Bedrock, Google Cloud Vertex AI, Microsoft Foundry, or an LLM gateway) can use one.

**Was approval required when the tool started?** Use `tool.accept_decision`, which the add-in sets at that moment.

- `manual`: approval was required before the tool ran.
- `auto_accept`: none was required. This covers most read-only tools, most built-in edit tools in "Accept all edits" or "Skip all permissions" mode, and connector tools after the user chose to always allow that connector's tools.
- `deferred`: none was required, and the tool is one of six that the add-in does not hold before they start: `execute_office_js` (which runs a script Claude wrote), `store_blob`, and Outlook's `present_draft_email`, `present_draft_event`, `set_appointment_recurrence` and `update_writing_style`. In "Skip all permissions" mode these six are usually recorded as `auto_accept`.

**Did the user see an approval card, and what was the answer?** `tool.accept_decision` records neither. For a `manual` call, a user who declined, or who pressed Stop before answering, leaves `tool.success` `false` and `tool.error_type` `user_rejected`.

**Did the tool change the document?** `tool.read_write` holds `read` or `write`, but for those six tools it follows the permission mode and not the tool's action. It is `write` in "Ask before edits" and "Accept all edits" mode and `read` in "Skip all permissions" mode.

**Is a missing value a fault?** It is expected in two cases. `tool.accept_decision` is not set when `tool.caller` is `server_tool`, meaning the model provider ran the tool, or on a call by a PowerPoint slide worker, which builds a slide for `delegate_slides`.